Beyond core net sales figures, a Claude Haiku 5.5 sub-agent reading one Apple quarterly report is also asked to pick up gross margins, guidance or other forward-looking remarks, and notable launches of products or services. Quarter-over-quarter comparisons are wanted only where the report states them. All of this is conditional on availability in the document. The request sits under the heading "Supplementary context (if available)" in the prompt written by the orchestrator, Claude Opus 5.5, in "Using Haiku as a sub-agent", a Claude Cookbook recipe published March 13, 2024.